Errors about the request body of a Claude API token count (`POST /v1/messages/count_tokens`) fall under two HTTP statuses. Status 413 goes with the code `request_body_too_large_after_decoding`. Status 400 goes with three codes: `request_json_values_limit_exceeded`, `request_body_encoding_unsupported` and `request_body_encoding_invalid`. A client finds the code by reading `error.details.error_code` from the response body.